**What the connection status tells you about a refused request**

In linked billing (Claude Platform OAuth, beta), a *connection* is the record that ties a customer's Claude organization to one of your user profiles. When no connection lets a request bill the profile that it names, the Claude API answers 403 `user_profile_billing_not_authorized` and gives no reason. Four causes are possible, checked in order. The first is a fault in the request itself. The other three are separated by checking whether the customer is linked through the app you expect.

| Status | Meaning | What restores customer billing |
| --- | --- | --- |
| `not_connected` | The customer hasn't linked through this app. A link through another of your apps, such as a separate test app, doesn't count. | Linking through this app |
| `disconnected` | The connection ended. The profile shows as **Unlinked** on your User profiles page, and `last_revoked_reason.type` says why. | Linking again |
| `connected` | The connection exists, yet the request was refused. | Checking for a very new connection or an old access token |

In the first two states, a request can bill only you. The refused request cost nothing, because a refusal that comes before Claude starts a reply bills no one. Repeating it unchanged is pointless: a `402` or `403` persists while its cause lasts, except in a new connection's first seconds.

To keep serving the customer meanwhile, send the request again with `bill_to: "self"` in `billing_policy`, authenticated as your operator service account and not with a customer's access token. Requests that send `billing_policy` need the beta header `user-profiles-billing-2026-10-01`. An organization that Anthropic has limited to billing customers can't pay for requests itself, so this fallback is closed to it.